After approving a batch of consolidation rules, the head of accounting at a DAO wants to see at a glance which were created, and whether they are already working.

Step 6 of the tres-rollup-rules skill, part of the TRES Finance plugin for Claude Code, tells Claude to color-code each per-rule result. Rollup rules merge repetitive sub-transactions into one entry per day or month.

- 🟢 Green means that `rollupRuleId` is present with no `validationIssues`, so the rule was created.
- 🟡 Yellow means that `rollupRuleId` is present with only non-blocking `validationIssues`, so the rule was created and the issue is noted.
- 🔴 Red means that an issue has `blocking: true` and there is no `rollupRuleId`. The rule failed, and Claude is told to quote the `message`.

The green and yellow rules are not active immediately. Newly created rules start in `PENDING` status and activate on the next processing cycle.